# Replacing a param on a resume: `thread.Params` and runner `Params`

`thread.Params` and a tool runner's `Params` can override a param that a resume would otherwise reuse on an Anthropic Go SDK message thread (beta), but only when given a different value. The alternative is passing the param to the call that resumes. Each param is replaced separately. Assigning the value these fields already hold, even the zero value, replaces nothing, and `option.WithHeader` does not replace a param either.